**Our budgeting spreadsheet has one tokens-per-document figure for "the Haiku family." Can I add Claude Haiku 5.5 to that same row as Claude Haiku 4.5?**

No, give it a separate row. A tokenizer is the component that splits text into the tokens a model counts, and these two Haiku versions don't share one. Claude Haiku 5.5 moved to the newer tokenizer used by Claude 4.7 and later models, while Claude Haiku 4.5 uses a different one. On the Claude API, identical input comes out at approximately 30 percent more tokens on Claude Haiku 5.5 than on Claude Haiku 4.5, and the precise gap varies with the content. As far as tokenization goes, Claude Haiku 5.5 belongs with Claude 4.7 and later models.